A consultancy builds the same museum audio-tour scripting agent for several clients, and each client already buys its cloud services from a different vendor. The lead developer needs to know where live session updates are available before quoting the work.

The session event stream of Claude Managed Agents, through which an app sends events to a session and follows the agent's progress, is offered on four platforms:

- Claude API
- Amazon Bedrock
- Claude Platform on AWS
- Claude Models on Google Cloud (Anthropic managed)

Its status is beta on every one of the four, and its beta header is `managed-agents-2026-04-01`. Amazon Bedrock and Claude Platform on AWS are listed as separate platforms, so a client on AWS has two entries to consider. The quote should describe the feature as beta whichever platform a client picks.